The cookbook-audit style guide in anthropics/claude-cookbooks contrasts a good introduction with a bad one. The good example starts from a concrete pain: GitHub Actions workflows fail for many reasons, and manually triaging those failures wastes senior engineer time every week. Only then does it present an AI observability agent as the solution. The bad example begins "In this notebook we will build a research agent" and goes on to list mechanics of the Claude Code SDK, including how to use the `query()` function and set up a `ClaudeSDKClient`.